**When Reconnect in `/mcp` doesn't connect a server**

You open `/mcp` in Claude Code, choose **Reconnect** for an MCP server or re-enable one that was disabled, and the server stays disconnected. When a setting that restricts MCP servers covers that server, Claude Code declines the connection on purpose and tells you so with this line, where `<name>` is the server's name:

```text
MCP server <name> is blocked by enterprise managed policy
```